A study coordinator at a university hospital is drafting a protocol for a Phase 2 drug trial and has to state when the whole trial counts as finished. One colleague suggests the date the last dose is given, and another suggests the date the results are written up.

The NIH/FDA clinical trial protocol template bundled with the clinical-trial-protocol skill in Anthropic's anthropics/healthcare GitHub repository answers this in Section 4.4, End of Study Definition. Its instruction reads: "A clinical trial is considered completed when participants are no longer being examined or the last participant's last study visit has occurred." Completion is therefore tied to participant examinations and visits. The coordinator writes the end-of-study definition around that final visit and deletes the italic instruction, since the template says instructional text should be removed from the protocol.